# Worked Example: Reading `commands/deploy.md` Line by Line

`commands/deploy.md` is the "Configuration-Driven Deployment" example from the command-development skill in Anthropic's plugin-dev plugin (claude-plugins-official repository). It is a slash command for a Claude Code plugin, so it takes the form these examples share: a Markdown file in the plugin's `commands/` directory, with YAML frontmatter above the prompt.

```markdown
---
description: Deploy application to environment
argument-hint: [environment]
allowed-tools: Read, Bash(*)
---

Deployment configuration for $1: @${CLAUDE_PLUGIN_ROOT}/config/$1-deploy.json

Current git state: !`git rev-parse --short HEAD`

Build info: !`cat package.json | grep -E '(name|version)'`

Execute deployment to $1 environment using configuration above.

Deployment checklist:
1. Validate configuration settings
2. Build application for $1
3. Run pre-deployment tests
4. Deploy to target environment
5. Run smoke tests
6. Verify deployment success
7. Update deployment log

Report deployment status and any issues encountered.
```

**Frontmatter.** Three fields appear: `description`, `argument-hint` and `allowed-tools`. A fourth field seen in these examples, `model`, is left out of this command.

**Configuration line.** The argument `$1` is embedded in the file name. Supposing the user passes `staging`, the path points to `config/staging-deploy.json` under the plugin root, and the `@` prefix references that file. This is how the command loads a configuration specific to the chosen environment dynamically.

**Live context.** Two inline bash calls, each written as an exclamation mark plus a backticked command, supply current facts. The `git rev-parse --short HEAD` call fills in the git state, and the `package.json` pipeline filtered for `name` or `version` fills in the build info.

**Checklist.** With configuration and context in place, the prompt lays out seven steps that run from validating settings to updating the deployment log, with smoke tests directly after the deploy step.